Estimators at a heating and cooling contractor cannot use the load-calculation plugin's skills. The developer, who long ago fixed the plugin to one chosen version, tried to nudge it by selecting that same version again. Nothing changed.

That plugin is pinned, and in the Claude Platform Plugins API, setting `served_version_id` to the version already served registers nothing on a pinned plugin. An upload alone registers nothing either. Registration with claude.ai is the step that makes a version's skills usable by members.

Once the version's content scan and the plugin's installation settings are ruled out as causes, the repair takes two requests in order:

1. Upload the files as a new version.
2. Set `served_version_id` to that new version.

Neither request is enough without the other while the plugin is pinned.